A developer who wants to influence how much Claude Opus 4.6 thinks can do so through the effort parameter and leave the actual amount to the model. The older alternative, the manual `budget_tokens` mode known as extended thinking, comes from earlier Claude models and is deprecated on Claude Opus 4.6. The mode in which the model makes the decision, guided by effort, is called adaptive thinking.